**Building a debug panel that shows Claude Fable 5.2's reasoning. `b.Thinking` is blank every time. SDK bug? (Go)**

It isn't a bug. Claude Fable 5.2 defaults its thinking display to omitted, which means that the thinking text comes back empty unless you ask for it. The same default applies to Fable 5 and 5.1, Mythos 5, 5.1 and 5.2, Opus 4.7 and later, and Sonnet 5 and later.

To opt in with the Anthropic Go SDK, set `Display` on the adaptive thinking config:

```go
adaptive := anthropic.ThinkingConfigAdaptiveParam{Display: anthropic.ThinkingConfigAdaptiveDisplaySummarized}

// inside anthropic.MessageNewParams:
Model:    "claude-fable-5-2",
Thinking: anthropic.ThinkingConfigParamUnion{OfAdaptive: &adaptive},
```

With the summarized display selected, your panel can read the text from the `Thinking` field of each `anthropic.ThinkingBlock` in the response.